**Q: Every memory `edit` in the event stream succeeded, yet one change is missing from the store. Where do I look? (Claude Managed Agents, self-hosted environment.)**

Look in the worker's log for a warning. A likely cause is a conflict: a memory that changed both in the store and in the sandbox since the previous sync. For a store attached with `access: "read_write"`, when the store's copy changed, the worker keeps the store's version and drops the agent's edit or deletion.

A successful tool call doesn't rule this out, because `write` and `edit` alter only the local copy and the conflict is resolved at the next sync. Nothing informs the agent, and the log warning is the sole sign of the loss. The feature is in beta.